A federated token, the short-lived Claude API credential minted through Workload Identity Federation, is scoped to one workspace and is treated there the way an API key is: the workspace's rate limits apply to it, and it follows the workspace's usage attribution. The token is issued only if the service account it acts as is a member of that workspace. Without the membership, the exchange fails.